**Inventory-planner skill: zero-velocity items**

According to the inventory-planner skill in Anthropic's small-business plugin, zero sales in 28 days means stop buying. That holds even when a reorder point (the stored stock level used to prompt a new order) set years ago in an ERP system such as NetSuite says otherwise, since following it puts working capital into stock that does not sell. The skill tells Claude to call the reorder point stale, recommend no reorder, state the units and dollars tied up, and suggest clearing them.